`bump-plugin-shas`, the action in `anthropics/claude-plugins-community` that refreshes pinned SHAs of external marketplace plugins, takes the same security posture as step 30 of its companion action `validate-plugins`. A marketplace entry's `url` and `path` are controlled by contributors, so the action validates them against the host allowlist and the metacharacter blocklist before any shell use. The allowlist comes from the `allowed-hosts` input, whose default is `github.com gitlab.com bitbucket.org`.